The infringement-triage skill in Anthropic's ip-legal plugin, found in the claude-for-legal repository, has Claude raise three flags for patent unenforceability defenses in its utility patent workflow. The first is inequitable conduct, the second is prosecution laches, and the third is assignor / licensee estoppel. The skill marks every one of them as attorney-only, so Claude's part is limited to flagging them.